Tests that supply a fake transport, without patching `httpx` as `respx` or `pytest-httpx` do, have a short path to `anthropic` Python SDK 1.x. They skip `httpx2.alias_httpx()` and just take their classes from `httpx2`, the SDK's fork of `httpx`. The request-to-response handler is typed with `httpx2.Request` and `httpx2.Response` and wrapped in `httpx2.MockTransport`.

```python
import httpx2
from anthropic import Anthropic

def fake(request: httpx2.Request) -> httpx2.Response:
    ...  # build the canned reply here

client = Anthropic(http_client=httpx2.Client(transport=httpx2.MockTransport(fake)))
```